After a run of practice questions on a Civil Procedure case, Amara cannot remember which ones she really knew and which ones she bluffed through. She wants a plain record.

Step 4 of the `cold-call-prep` skill, in the Law Student plugin of Anthropic's claude-for-legal repository, has Claude close the drill with a markdown summary. It is headed with the case and date, gives the number of questions drilled, and sorts them into three groups:

```markdown
# Cold-Call Prep — [case] — [date]

**Questions drilled:** [N]
**Strong:** [questions where they were confident + right]
**Shaky:** [questions where they guessed or hedged]
**Missed:** [questions where they didn't know]
```

Strong requires both confidence and a right answer. A question where Amara guessed or hedged goes under Shaky, and one she simply didn't know goes under Missed.